**`Anthropic.Aws` showed up in my NuGet search next to `Anthropic.Bedrock`. I figured AWS means Bedrock, so why two?**

They serve two different platforms. `Anthropic.Bedrock` is the Anthropic C# SDK package for Amazon Bedrock. `Anthropic.Aws` is the package for Claude Platform on AWS, where the client class is `AnthropicAwsClient`. That client is available in beta.

If Claude Platform on AWS is the one you use, you also tell `AnthropicAwsClient` which workspace to work with. There are two ways to do so: set `WorkspaceId` on the client, or set the `ANTHROPIC_AWS_WORKSPACE_ID` environment variable.

If you're on Bedrock, stay with `Anthropic.Bedrock` and choose the client by endpoint: `AnthropicBedrockMantleClient` for `bedrock-mantle`, or `AnthropicBedrockClient` for `bedrock-runtime`.